Amara, a backend engineer, watched the lead agent in her Claude Code session approve a teammate's migration plan, yet the teammate never began. She needs to know which message went missing.

Claude Code agent teams use structured protocol messages, and these can fail to reach a mailbox like any other message. For four of them (a plan approval, a plan rejection, a shutdown request and a shutdown rejection) the error names what wasn't delivered:

```text
Failed to write the <message> to <name>'s inbox — nothing was sent
```

Amara would find `plan approval` in the `<message>` position. That term means the lead's decision approving a teammate's plan. It should not be confused with the `plan approval request`, the teammate's own plan submission, which is a separate message with different error text. Here the lead has to resend its approval.